**Q: I'm writing a typed wrapper around the Claude API's organization calls. What shape comes back after I add a user to a Workspace?**

Create Workspace Member (`POST /v1/organizations/workspaces/{workspace_id}/members`) returns a `WorkspaceMember` object with four fields:

- `type`, the object type, which is always `"workspace_member"`
- `user_id`, a string
- `workspace_id`, a string
- `workspace_role`, the role of the Workspace Member, of type `WorkspaceRole`

Model the response role separately from the request role. The request's `workspace_role` has the type `NoBillingWorkspaceRole` and cannot be `workspace_billing`, while the response's `WorkspaceRole` lists `"workspace_admin"`, `"workspace_billing"`, `"workspace_developer"`, `"workspace_restricted_developer"` and `"workspace_user"`.